Lena is wiring a recording indicator into an agent desktop for a pharmacy's customer line. Her code sends a command to the recording and then checks its state, but she built both URLs from the same word. The Zoom Contact Center API, as listed in the Zoom plugin's rest-api reference, spells them differently and files them under different tags:

```
PUT /contact_center/engagements/{engagementId}/recording/{command}   engagementRecordingControl
GET /contact_center/engagements/{engagementId}/recordings/status     EngagementRecordingStatus
```

Controlling the recording uses singular `recording` and belongs to the Call Control tag. Polling the recording's status uses plural `recordings` and belongs to the Engagements tag. Her fix is to keep `recording` in the PUT path and use `recordings/status` for the GET.